**Q: My script logs `id` from the response after deleting a skill version through the Claude API. There's also a `skill_version_id` field now. Are these two different things?**

They hold the same value, but you should switch to `skill_version_id`. In the `DeletedSkillVersion` object that the Claude API's Delete Skill Version endpoint returns, `skill_version_id` is the ID of the Skill Version that was deleted. The `id` field is deprecated in favor of `skill_version_id`, and it always matches it. Your logs will therefore show identical output after the change. A response carries both fields:

```json
{
  "id": "id",
  "skill_version_id": "skill_version_id",
  "type": "skill_version_deleted"
}
```